**Q: One of our teams runs Claude on Microsoft Foundry, another on Google Cloud, a third on Bedrock. Before we standardize on sending JSON schemas for Claude's responses, is any of those still in beta?**

None of them is. Structured outputs, the feature that makes Claude's response follow a JSON schema sent with the request, are stable with a raw JSON schema on each platform you named. The full set of platforms with stable status is:

- Claude API
- Amazon Bedrock, including bedrock-runtime
- Claude Platform on AWS
- Claude Models on Google Cloud, both Anthropic managed and Google managed
- Microsoft Foundry

For the Google Cloud team, the status is the same whichever of the two management options they use. Each team still needs a model that supports structured outputs, such as `claude-opus-5-6` or `claude-sonnet-5-6`.